**Q: I assumed that every model I list in `fallbacks` is guaranteed its turn. Is that still true when the conversation is on a message thread?**

No, that guarantee doesn't exist. On a message thread, the Claude API might skip a fallback model during server-side fallback, the beta feature (header `server-side-fallback-2026-07-01`) that retries a refused request on another model. Your thread code shouldn't infer who answered from the order of the list. Read it from the response: the top-level `model` names the model that produced the returned message, and a `fallback_message` entry in `usage.iterations` signals that a fallback model ran. If a refusal came partway through a stream, take the model from the last `fallback` block's `to.model`.